On Monday morning, Wen opens Claude Code and finds her tool connections gone: the ones checked into her project, the ones in her home config, those that came with a plugin, and her claude.ai connectors. On Friday they all worked. IT had pushed a new file to laptops over the weekend.

The symptoms match a deployed `managed-mcp.json`, which gives administrators exclusive control over MCP servers. From their next launch, users can't use the servers in `.mcp.json` and `~/.claude.json` files or in plugins. Wen can't work around it from the command line either, since adding servers with the `--mcp-config` CLI flag is blocked too. The file also suppresses the claude.ai connectors Claude Code fetches itself, unless the administrator allows them alongside the managed set. Wen's route is to ask her administrator to add the servers she needs or allow the connectors.